**My agents mostly react to things that come in and hand work to the next stage. I assume that's a message bus job, not a shared-state one. Right?**

Yes. Anthropic's post on multi-agent coordination patterns (April 10, 2026) advises a message bus over shared state when agents react to events in a pipeline. In a message bus, agents subscribe to topics and a router delivers matching messages, and the post describes the pattern as efficient at routing events to capable agents. The illustration it gives is a security operations system that handles alerts stage by stage, where each event sets off the next one. Shared state, a store that all agents read and write, is meant for a different kind of work.